For an operations dashboard at a food-delivery company, Ingrid is designing a table that gains a row each time someone retires a vault credential. She needs to know which columns the reply can fill.

The Claude API's beta Archive a Credential endpoint (`POST /v1/vaults/{vault_id}/credentials/{credential_id}/archive`) has an example 200 response with nine fields: `id`, `archived_at`, `auth`, `created_at`, `metadata`, `type`, `updated_at`, `vault_id` and `display_name`.

```json
{
  "id": "vcrd_011CZkZEMt8gZan2iYPQfSkw",
  "archived_at": null,
  "auth": {
    "mcp_server_url": "https://example-server.modelcontextprotocol.io/sse",
    "type": "static_bearer"
  },
  "created_at": "2026-03-15T10:00:00Z",
  "metadata": {
    "environment": "production"
  },
  "type": "vault_credential",
  "updated_at": "2026-03-15T10:00:00Z",
  "vault_id": "vlt_011CZkZDLs7fYzm1hXNPeRjv",
  "display_name": "Example credential"
}
```

Ingrid notes that `auth` and `metadata` are nested objects in this example, so she stores them separately from the flat columns. She plans no column for the secret, since sensitive fields are never returned.